**I figured the Claude Academy course "Introduction to agent skills" stops once you've written a basic SKILL.md. Does it go any further than that?**

It goes well past that point. Your first SKILL.md, the file in which a Claude Code skill is written, is where the course starts. It ends at a full skills-based workflow with three aims: keeping Claude consistent, keeping it context-efficient, and keeping it aligned with your team's standards. Along the way it covers skill descriptions, `allowed-tools`, organizing larger skills, sharing them, and diagnosing problems with the skills validator and `claude --debug`. All of that fits into 6 lessons.